A `{"type": "null"}` branch in `anyOf` is one way to let a schema value be missing when you use structured outputs or strict tool use with Claude Sonnet 5.6. It matters when the schema requires a value that your input text doesn't contain. In that situation Claude Sonnet 5.6 can make up a value or fail to match the schema. The schema itself must allow `null`, because a prompt that asks for `null` isn't enough.